A client that waits for `agent.thread_message_received` to see a dynamic workflow run report back, in a Claude Managed Agents session (beta), is waiting for the wrong signal. The agent learns of the run's end off the stream. The client sees `workflow_run.status_ended` and then the events of a turn that the agent takes in response, unless archiving or terminating the session is what ended the run. What prompts that turn is a server-sent message that appears on no stream, called the ending notice.